An admin who tries to pull chat or file content from Claude's Compliance API with a key from the Claude Console gets 403 Forbidden, because those endpoints need scopes that the key cannot hold. That credential, the Console Admin API key, reaches only the Activity Feed plus Safety Cases and Safety Notices. Each has a timing condition: the feed needs a key made while the Compliance API is on, and the safety endpoints need one made while the organization has the Safety Cases API available.